**Q: I've run creative tests for years, and my rule is to settle how you'll pick a winner before the numbers come in. Am I right that the testing skill in Instagram Reels Skills - Automations.app works that way too?**

Yes. The `reels-creative-experiment` skill is described in its Claude marketplace listing as using pre-agreed decision rules, together with matched evidence. What it plans is a bounded comparison, and the listing names four things that can be compared: hooks, pacing, format or CTA (call to action). For example, a plan might compare two hooks for a Reel, with the decision rule agreed ahead of time. The listing frames the skill's job as planning that comparison, and it belongs to a plugin of 12 instruction-only Instagram Reels skills.